A bakery-ordering app has a Python generator that prints an agent definition for Claude Managed Agents (beta). The developer swapped `< agent.yaml` for `< <(python3 gen.py)`, assuming the two redirects were equivalent, and the agent's settings stopped arriving.

They differ in timing. Anthropic's `ant` CLI checks stdin a single time and waits 10 ms at most. If no data has arrived by then, it doesn't read stdin at all. A file redirect, a heredoc or a here-string (`<<<"$body"`, available in bash and zsh) has its data ready when `ant` starts. Output from a command that is still running, whether through `cmd | ant ...` or `ant ... < <(cmd)`, may arrive too late and go unread.

Either of these forms is ready in time:

```sh
ant beta:agents create < agent.yaml
body=$(python3 gen.py) && ant beta:agents create <<<"$body"
```